**Keeping one TestDino projectId through a conversation**

Once a TestDino project has been chosen in a conversation, Claude is meant to keep using its identifier, the `projectId`, until that conversation ends. The choice starts from the response of `health`, TestDino's tool for confirming PAT validation status, connection status and access: Claude picks the correct organization and project out of what the tool returns. Both instructions, extracting the target and reusing its `projectId`, belong to the TestDino plugin's `testdino-health` skill on GitHub at anthropics/claude-plugins-community.